**Checking a slash command's argument against allowed values**

When a Claude Code plugin command should accept only `dev`, `staging` or `prod`, it can test its first argument, `$1`, with a line of inline bash. A match against the regular expression echoes `VALID`, and anything else echoes `INVALID`:

```markdown
!`echo "$1" | grep -E "^(dev|staging|prod)$" && echo "VALID" || echo "INVALID"`
```

The command that contains this line declares `argument-hint: [environment]` and `allowed-tools: Bash(*)` in its frontmatter. It is `commands/build-env.md`, which the plugin-dev plugin's command-development skill in anthropics/claude-plugins-official presents as its "Validated Input Command".